**Choosing a platform for a Claude app that reads receipts**

*We haven't decided between AWS, Google Cloud, Microsoft Foundry and going direct. The app sends photos to Claude. Does that narrow the options?*

It rules nothing out, because vision (sending images to Claude) is stable on all seven platforms: the Claude API, Claude Platform on AWS, Amazon Bedrock, Amazon Bedrock (bedrock-runtime), Claude Models on Google Cloud (Anthropic managed), Claude Models on Google Cloud (Google managed) and Microsoft Foundry.

Three of them carry restrictions. Amazon Bedrock, Amazon Bedrock (bedrock-runtime) and the Google-managed platform accept only base64 image sources, where the encoded image travels inside the request body, and their request size limits are lower. Check the exact platform name, since AWS and Google Cloud each have restricted offerings alongside one without those notes.